**Who supplies the maps and weather that Claude shows?**

Curious newcomer here. When Claude displays a map or the weather on our Team plan, does Anthropic build that itself, and whose privacy terms cover it?

**Answer:** Google Maps powers both the maps and the weather content in Claude. A third-party service is involved, so some data goes to Google, and that data is subject to Google's privacy policy. Google gets generic search requests that Claude derives from the query, along with the user's IP address and, with the user's consent, location data. The prompt itself is not sent. Maps are enabled by default on Team plans. On Enterprise plans they are off until an Owner or Primary Owner enables them.